**Telling a reader what an eval page shows**

Someone opening an extra page from an eval or hillclimb run in the `claude-api` skill needs to know whether a higher or a lower score is the good direction, and what the score measures at all. They also need one plain sentence describing the contents, the time of the build, and the run's identifying details: flow, cases x reps, grader and model. Details that do not exist yet at that stage are left off. All of this goes at the top of any custom page built beyond the builder's `report.html`.